`/research-synthesis` is the user research command of Anthropic's Design plugin in `anthropics/knowledge-work-plugins`.

```
/research-synthesis
```

It accepts interview transcripts, survey results or usability test notes, and it returns themes, insights and prioritized recommendations. Used standalone, with no integrations, it relies on transcripts that the user pastes in. When user feedback tools are connected, the command can pull raw data from them instead.